An auction house's lot-description tool lets cataloguers attach condition reports mid-conversation. Its database row for each attachment stores the uploaded file's ID and nothing else, and the developer is wondering whether that suffices for taking a report off again.

One more column is needed. When the Ruby SDK attaches a file to an open Claude Managed Agents session with the beta method `client.beta.sessions.resources.add`, the return value is a resource with an ID of its own, such as `"sesrsc_01ABC..."`. Detaching requires that resource ID together with the session's ID.

```ruby
resource = client.beta.sessions.resources.add(
  session.id,
  type: "file",
  file_id: file.id
)
puts resource.id # "sesrsc_01ABC..."

client.beta.sessions.resources.delete(resource.id, session_id: session.id)
```

So `file.id` goes into `add` as `file_id:`, and `resource.id` goes into `delete`. The tool should save `resource.id` when `add` returns.